**`client.skills.create` and the `container` parameter**

`client.skills.create(...)` and `client.beta.messages.create(...)` are the two Anthropic Python SDK calls that put a custom skill to work. A custom skill is a directory of instructions (a required `SKILL.md`) plus optional scripts and resources. The first call uploads it and returns an object with an ID. The second call names that ID inside `container`. The Claude Cookbook tutorial on custom Skills, published October 15, 2025, outlines the sequence:

```python
# 1. Create skill
skill = client.skills.create(
    display_name="My Skill",
    files=files_from_dir("path/to/skill")
)

# 2. Use in messages
response = client.beta.messages.create(
    container={
        "skills": [{
            "type": "custom",
            "skill_id": skill.id,
            "version": "latest"
        }]
    },
    # ... rest of message parameters
)
```